**Q: The Anthropic SDK for Python credits Karen Petrosyan and httpx-aiohttp by name. What does that credit signify about the library's authors and the SDK?**

It tells you where the code came from and nothing more. The SDK includes a vendored (copied-in) httpx-aiohttp 0.2.0, and the NOTICE.md in `src/anthropic/_vendor/httpx_aiohttp/` lists the library's name, version, copyright (© 2025, Karen Petrosyan) and BSD-3-Clause license. The notice closes with this statement: "Attribution here records provenance only. Nothing in this SDK is endorsed or promoted by the authors of httpx-aiohttp." The credit therefore should not be read as the httpx-aiohttp authors backing or recommending any part of the Anthropic SDK for Python.